**Suspension: keep the link and the refresh token**

Suspension of a linked customer's organization is one reason for `invalid_grant` on a token refresh in Linked billing (Claude Platform OAuth, beta). The stored refresh token works again once the suspension ends. So stop refreshing that customer, but hold on to the token and leave the customer linked. The error response doesn't identify a suspension. To find out, ask Anthropic support, or your Anthropic account team if you have one.